Validate External Key is an endpoint in the Claude API's beta organization API. It takes an external key config, meaning an organization's record of a key held in the customer's own KMS, and tests that config against the KMS. Anthropic runs an encrypt/decrypt roundtrip with the configured key and reports whether it worked. An administrator calls it to confirm that the configured KMS key is actually usable by Anthropic.